**What is an "evergreen estate map"?**

It's Michael Moore's term, in Anthropic's December 2026 article "Seven security projects for defenders to start now," for a complete, current map of an organization's assets. The map covers anything an attacker could target, use to get in, or use to move laterally. That includes network devices and operational technology (OT) devices as well as servers and workstations. For each asset, it records what the asset is, who owns it, what it does, what data it holds, and how it connects to everything else. For OT, Moore points to the asset inventory guidance from CISA and its partners as a good place to start.